**On the Claude mobile app I retyped my blocked question without the bad part and sent it. Still denied. What now?**

Sending a corrected copy leaves the original in the chat. When your Claude Enterprise organization uses Inference hooks, its AI security server gets the whole conversation with each request, and a server that evaluates the whole transcript will deny the follow-up too.

In claude.ai, Claude Desktop and the mobile apps, edit the denied message itself, or an earlier one. Starting a new chat also works. If you make the edit on the web or in Claude Desktop, the message's attachments are resent unless you remove them.